Tomás is building an automated code-migration agent and wants the files it edits to be recoverable. He added `"fileCheckpointingEnabled": true` to his settings file, but the key had no effect on his agent's sessions or on his scripted Claude Code runs.

File checkpointing, the snapshotting of files that Claude edits, has separate switches outside interactive use. In an Agent SDK session, he turns it on with the SDK's `enableFileCheckpointing` option. In a bare `-p` run of Claude Code, he sets this environment variable:

```
CLAUDE_CODE_ENABLE_SDK_FILE_CHECKPOINTING=true
```

One thing overrides both. If his organization's managed settings set `fileCheckpointingEnabled` to `false`, checkpointing stays off in `-p` runs and Agent SDK sessions on Claude Code v2.1.331 or later, whichever switch he uses.